Suppose a Claude Enterprise organization runs an Inference hooks AI security server that judges only files (file checks are in beta) and ignores prompts. Once its circuit breaker trips, the breaker stays that way until **Enforce verdicts** is switched on again, because recovery is probed with a prompt and the server gives no answer. Prompt verdicts are therefore required even from a files-only server. The same requirement comes from **Test connection**, which sends a test prompt and no file frame.